# Memory Stores in the Anthropic Terraform Provider

The Anthropic Terraform provider manages an Anthropic organization and its Claude Managed Agents resources as code. It is in public beta, and its only official source address is `anthropics/anthropic`. One of its data sources, `anthropic_beta_memory_store`, looks up a memory store that already exists.

In the provider's documentation, a `memory_store` is a named container for agent memories, and each store is scoped to a workspace. An agent reaches those memories through a session. When a store is attached to the session via `resources[]`, it is mounted as a directory, and the agent can both read from and write to that directory.

A store is known by both an ID and a name, and they do different jobs. The ID has the form `memstore_...`, and it is what the data source needs: `memory_store_id`, a string, is the only required argument. The `name` is meant for people and runs from 1 to 255 characters. It also shapes what the agent sees, because the slug of the store's mount path under `/mnt/memory/` is derived from the name.

Attachment depends on the state of the store. A store can be archived, and the documentation states that archiving can't be undone. From then on the store can't be attached to new sessions, the store itself can't be updated, and its memories can't be created or updated. Four operations remain available on an archived store: reading its memories, deleting them, redacting their versions, and deleting the store.